A person who has never used Claude cannot go straight to paying; an account has to be set up first. That happens at claude.ai in a web browser, where an email address plus the "Continue with email" button starts the process, and "Continue with Google" is the alternative when applicable. This is the opening step for new users on the way to the Claude Pro plan, the paid plan for individual consumers.